A root cause should be recorded even when an escalated problem disappears without anyone fixing it. Self-resolution counts as a valid reason to de-escalate the issue, yet it does not remove the need to document why the problem happened. That rule is one of the de-escalation criteria in the customer-escalation skill, which belongs to the customer-support plugin that Anthropic publishes in its knowledge-work-plugins GitHub repository.